**Invalid user data sent to Zoom**

A badly formatted email or a missing required field is what to look for when Zoom rejects the data for a new user. The partner-built Zoom plugin's guide to creating a Zoom user and scheduling that user's meeting names invalid user data as the cause and gives the solution as "Check email format, required fields". The error it associates with this problem is 400 Bad Request.